"Improving frontend design through Skills," an Anthropic article dated November 12, 2025, pointed developers to three resources. For getting started with distinctive interfaces from Claude, it named Anthropic's frontend design cookbook and the frontend design plugin in Claude Code, which it described as new. For developers who wanted to create their own frontend skills, meaning documents of design guidance that Claude loads on demand, it named skill-creator.